**My understanding is that the algorithmic-art skill keeps adjustable values in one object that always has the seed in it. Is that right, and what else goes in?**

That's right. Anthropic's algorithmic-art skill (anthropics/skills) has Claude use a `params` object that always includes `seed` for reproducibility, plus colors and whatever controls the algorithm:

```javascript
let params = {
  seed: 12345,  // Always include seed for reproducibility
  // colors
  // Add parameters that control YOUR algorithm:
  // - Quantities (how many?)
  // - Scales (how big? how fast?)
  // - Probabilities (how likely?)
  // - Ratios (what proportions?)
  // - Angles (what direction?)
  // - Thresholds (when does behavior change?)
};
```

For choosing parameters, the skill says to focus on the properties the system needs to be tunable instead of thinking in terms of "pattern types." The question it suggests is "What qualities of this system can be adjusted?"